**Q: When I update `networking` on an environment variable vault credential in the Claude API, I can send just the part I'm adding and it merges with what's stored, correct?**

That's not how this field behaves. On the beta Update a Credential endpoint (`POST /v1/vaults/{vault_id}/credentials/{credential_id}`), the `networking` value in an `auth` object of `type: "environment_variable"` is the credential's new networking scope, and it replaces the stored scope as a whole. Send the complete scope that you want the credential to have, including the parts of the current one you mean to keep. The same endpoint treats `metadata` differently: that parameter is a patch, in which omitted keys are preserved.